To see how far a single Claude model's Swahili result trails its Spanish result, read down that model's column in Anthropic's multilingual scores. Claude Haiku 5.5 shows 94.0% for Swahili and 98.1% for Spanish, a gap wider than the noise threshold of roughly 1 percentage point. Reading across columns to decide which model is best is a misuse, as each column is relative to its own model's English score. These relative figures come from the Global-MMLU benchmark.